`~~monitoring` is the placeholder that the `/debug` skill in Anthropic's Engineering plugin uses for a connected monitoring tool. If such a tool is connected, the skill tells Claude to pull logs, error rates, and metrics from around the time of the issue. It also tells Claude to show recent deploys and config changes that may correlate with the problem. The plugin is published in the knowledge-work-plugins repository.